# Pull request description: change the Claude model for the report job on Amazon Bedrock

**Change**

The report job calls Claude through Amazon Bedrock's `bedrock-runtime` endpoint. This pull request replaces Claude Haiku 4.5 with Claude Opus 5.5 in the job's own settings file.

```diff
- REPORT_MODEL=global.anthropic.claude-haiku-4-5-20251001-v1:0
+ REPORT_MODEL=global.anthropic.claude-opus-5-5
```

**What stays: the prefix**

Both values begin with `global.`. On `bedrock-runtime`, a call passes an inference profile ID, which is the base model ID preceded by a prefix such as `global.` or `us.`. The requirement holds for dated models and for models of the Claude 4.6 generation and later, so the prefix remains in the new value.

**What goes: the date and the suffix**

Claude Haiku 4.5 predates the 4.6 generation, so its base ID on this endpoint follows `anthropic.claude-{name}-{major}-{minor}-{YYYYMMDD}-v1:0`. Newer models follow `anthropic.claude-{name}-{major}[-{minor}]`, which amounts to the Claude API ID with `anthropic.` in front, as in `anthropic.claude-sonnet-5`. The missing suffix in the new value is intentional. Anthropic stopped using `-v1` with Claude Sonnet 4.6 (`anthropic.claude-sonnet-4-6`). Had we chosen Claude Opus 4.6, the base ID would be `anthropic.claude-opus-4-6-v1`, the final Bedrock ID that has it.

**Future upgrades**

The new value will not pick up later Claude Opus versions. Anthropic leaves the weights and configuration of an existing model ID as they are and releases an updated version under a new ID, so each upgrade needs another edit to this line.

**Follow-up**

Our reminder for deprecation and retirement refers to the old ID. Every model ID, with or without a date, has a distinct schedule, so the reminder should now track the Claude Opus 5.5 ID.